**Q: I installed Claude Code with npm 12, and now `claude` prints an error and quits with status 126. Did I break something?**

That exit status matches a case Claude Code 2.1.346 handles on purpose. With npm 12, npm can skip Claude Code's install script. When that happens, `claude` exits with status 126, and as of 2.1.346 the error message gives the command that fixes it. Read the error and run the command it shows.

Also note that the Claude Code README marks installation through npm as deprecated. On macOS and Linux, the recommended method is:

```bash
curl -fsSL https://claude.ai/install.sh | bash
```

On Windows, the recommended method is `irm https://claude.ai/install.ps1 | iex` in PowerShell.